No AWS account is needed to evaluate or demo Eksplane: a single Linux machine or a GitHub Codespace can hold the entire AWS/EKS platform together with a sample shop, ready for hands-on practice. This trial or sandbox setup is provided by `try-it`, one of the skills in the Claude marketplace's Eksplane plugin.